Marta maintains a help center for a small software company, and she wants its search box to find articles by meaning instead of exact words. She writes code with Claude Code all day and dislikes switching to a separate dashboard each time she checks her stored data.

The Pinecone plugin, listed in the Claude plugin marketplace on claude.com, addresses this. It brings the Pinecone vector database directly into the Claude Code workflow. According to its listing, the plugin is a toolkit for three jobs: managing vector indexes, querying data with natural language, and rapidly prototyping semantic search applications, which are search tools that match on meaning. All three happen without leaving the editor. Marta can look after her indexes, ask questions about her data in plain words, and sketch the first version of her search feature in the same place where she writes the rest of it.